**I figured including my computer's sound in a screen share on Zoom's web Video SDK needs its own separate method. Is there one?**

A separate method isn't needed. In the Zoom Video SDK for Web, you use the regular `startShareScreen` call on the media stream and pass the option `{ secondaryAudio: true }` as the second argument to share with system audio. The Zoom plugin's reference in anthropics/knowledge-work-plugins gives this example:

```javascript
const stream = client.getMediaStream();
const shareElement = document.getElementById('share-element');

// Share with system audio
await stream.startShareScreen(shareElement, {
  secondaryAudio: true
});
```

The first argument is the page element used for the share. `stream.isStartShareScreenWithVideoElement()` tells you whether that should be a video element or a canvas, and `await stream.stopShareScreen()` ends the share.